A contractor named Yusuf tightened the settings on a client's automated error report, and now it misbehaves in a different way each time he runs it. The project is the Sentry triage quickstart in `anthropics/claude-quickstarts`, whose debugging table gives likely causes:

- **`mcp_egress_blocked_error`:** `allow_mcp_servers: true` is missing from the environment's `networking`. Restore it and re-run setup.
- **No Sentry tool is ever called:** `mcp_toolset` is missing, its `mcp_server_name` doesn't match the `mcp_servers` entry, or the tools were disabled in the Console after an agent update.
- **A 403 from Sentry inside a tool result:** the grant lacks **Inspect Issues & Events** and **Seer**, or the organization rejects user-bound OAuth tokens.
- **The session parks waiting for confirmation:** a tool's `permission_policy` is `always_ask`. Scheduled runs have no one to answer, so Yusuf sets it back to `always_allow` and re-pins the deployment.